**Client first or tracer first?**

*Team lead, drafting a setup checklist:* For OpenTelemetry tracing with the Anthropic Java SDK, my draft says to create the client, send requests, and attach tracing whenever convenient. Is that safe?

No. The tracer provider, the OpenTelemetry object that your span processors are added to, must be registered before the first call you want traced. Put the checklist in this order:

1. Build an `SdkTracerProvider`.
2. Register it with `OpenTelemetrySdk.builder()...buildAndRegisterGlobal()`.
3. Create the client with `AnthropicOkHttpClient.fromEnv()`.
4. Make your Claude API calls.
5. Run `tracerProvider.close()`.

```java
var tracerProvider = SdkTracerProvider.builder()
    .addSpanProcessor(SimpleSpanProcessor.create(LoggingSpanExporter.create()))
    .build();
OpenTelemetrySdk.builder()
    .setTracerProvider(tracerProvider)
    .setPropagators(ContextPropagators.create(W3CTraceContextPropagator.getInstance()))
    .buildAndRegisterGlobal();

var client = AnthropicOkHttpClient.fromEnv();
// ... make calls ...
tracerProvider.close();
```

This version prints each span to the console.